`none` as a tool choice on the Claude API has two different token outcomes. When the request provides no `tools`, it uses 0 additional system prompt tokens, and this is the only listed case with a zero count. When the request provides at least one tool, the API includes the special system prompt that enables tool use, and `none` carries the same count as `auto`. On Claude Opus 4.7 that shared count is 675 tokens, and on Claude Sonnet 5.5 it is 286 tokens.